**How to Start a Deployment with the Deploy on AWS Plugin**

This guide covers the Deploy on AWS plugin from the Claude plugin marketplace, which deploys applications to Amazon Web Services (AWS).

**Step 1: Meet the prerequisite.** The plugin requires the AWS CLI, the command line interface for AWS, with credentials already configured.

**Step 2: Trigger the deploy skill.** A natural language prompt starts it. The marketplace listing gives these examples:

```
deploy to AWS
host on AWS
estimate AWS cost
generate infrastructure
```

**Step 3: State whether the workload is for production.** Unless told otherwise, the plugin chooses a minimal, dev-sized configuration. Specify "production-ready" for a production workload, and you get multi-AZ, redundant configurations instead. Multi-AZ means that resources are spread across more than one AWS Availability Zone.

**Step 4: Answer the questions it raises.** Expect to be prompted only when a choice is genuinely ambiguous. Straightforward decisions are made automatically, so they do not come back to you as questions.

**Step 5: Know where security enters.** The listing describes two safeguards at two different moments. While the infrastructure code is being generated, the plugin applies security defaults. Then, before every deployment, it runs a security check.